**How to remove a service account from a workspace with the Claude API**

1. Obtain the right credential. The Delete Service Account Workspace Member endpoint needs an OAuth access token with the `org:admin` scope. Get one from a workload identity federation rule, or log in with this command:

```
ant auth login --scope org:admin
```

An Admin API key will not work here, because the endpoint does not accept Admin API keys.

2. Collect two identifiers. The request path needs the workspace's tagged ID, which has the form `wrkspc_...`, and the service account's tagged ID, which has the form `svac_...`.

3. Send the request with the `DELETE` method, putting those two IDs in place of the path parameters:

```
DELETE /v1/organizations/workspaces/{workspace_id}/service_accounts/{service_account_id}
```

4. Read the response. The `ServiceAccountRemoveResponse` object has three fields. Its `type` is `"service_account_workspace_member_deleted"`, which is also the field's default. The string `service_account_id` holds the tagged service account ID named in the delete request, and the string `workspace_id` holds the tagged workspace ID named in that same request.

5. Retry if the outcome is unclear. Removal is idempotent, meaning that sending the same delete request again has the same effect as sending it once. A script that lost its connection before reading the response can repeat the call with the same two IDs.